**Q: I'm trying to connect Cursor to AgentMail's MCP server and the OAuth step is giving me trouble. Since the plugin is in the Claude marketplace, I figure its MCP help only applies to Claude apps?**

It applies more widely than that, and Cursor is named explicitly. The `agentmail-mcp` component of the AgentMail plugin configures or troubleshoots the hosted AgentMail MCP server for Codex, Claude Code, Cursor, Claude.ai, ChatGPT, or another Streamable HTTP MCP client. The topics it is meant for include installation, OAuth and API-key headers. An OAuth problem while connecting Cursor to the hosted server therefore falls within what `agentmail-mcp` is designed to handle.